**Key is set, but how does PHP know which Foundry endpoint to hit?**

*`ANTHROPIC_FOUNDRY_API_KEY` is exported. I can't see where the address of our Azure resource goes, though, and `new` gets rejected.*

Both problems have the same fix. The Microsoft Foundry client in Anthropic's PHP SDK has a private constructor, so it is created through the factory method `fromEnvironment()`, and that call is where the address goes. Either a `baseUrl` or a `resource` is required. With a `baseUrl`, it looks like this:

```php
use Anthropic\Foundry;

$client = Foundry\Client::fromEnvironment(
    baseUrl: 'https://<resource>.services.ai.azure.com/anthropic/v1',
);
```

Put your resource's name where `<resource>` stands in the URL. The key stays in `ANTHROPIC_FOUNDRY_API_KEY`, which `Foundry\Client` reads on its own.